**Q: We run an OpenTelemetry setup. How would I register it with our Claude organization, and then find which destinations apply to certain workspaces?**

The Claude API's beta Organization endpoints call this a telemetry destination, and both operations use the same collection path:

```
POST /v1/organizations/telemetry_destinations
GET  /v1/organizations/telemetry_destinations
```

Sending the `POST` (Create a Telemetry Destination) registers an OpenTelemetry destination for the organization. The `GET` (List Telemetry Destinations) returns the organization's destinations, newest first. That list can optionally be narrowed to the destinations that cover given workspaces, which answers the second half of your question.